**Q: Does the asset-comps map look ahead at all? I believe there's a part on what the market looks like at launch.**

There is. The competitive map written by the asset-comps skill in Anthropic's anthropics/life-sciences repository has a Competitive Dynamics heading with a short paragraph on each of three topics.

The first, temporal projection, asks what the landscape will look like at the likely launch of the subject asset, the drug being analysed. The second, combination threats, covers multi-target approaches that could change the competitive calculus. The third, emerging threats, deals with novel modalities or approaches. All three are written as paragraphs, since the skill allows no lists under this heading.